# Configuration review: import settings for Claude Desktop on 3P over MDM

An admin is moving a Claude Enterprise organization to Claude Desktop on 3P, the desktop app that sends inference through a third-party provider. The goals are to let users import claude.ai history, remind them to do it, let them export their data, and count imports. The proposed values:

```
Under claudeAiImport:
  enabled                    not set
  bannerBehavior             off
  exportEnabled              true
  allowedOrganizationUuids   the company's claude.ai organization

Telemetry:
  otlpDesktopLogLevel        not set
```

**`enabled`: blocking.** With MDM or a bootstrap server, the import wizard stays off until `enabled` is `true`. The Enterprise Admin Console equivalent is Capabilities > Claude.ai data import > Enable import. Users open the wizard with "Import…" under Settings > Import & export.

**`exportEnabled`: currently does nothing.** It takes effect only when `enabled` is also `true`. Once active, session export writes a user's Claude Desktop data, such as sessions, projects, memory, scheduled tasks, skills, and uploaded plugins, to a zip file. The file is unencrypted and omits Claude Code CLI sessions.

**`bannerBehavior`: misses the goal.** `off` is the default. The other values are `detect` and `show`. This key governs the prompt to import that appears when a user starts a new chat or task.

**`allowedOrganizationUuids`: confirm the side effects.** It needs 2.26454.0 or later. Import is limited to the listed organizations by sign-in, personal accounts are refused, and import from files or earlier local sessions is off, so session export zips couldn't be imported. Automatic import of earlier third-party sessions isn't affected.

**`otlpDesktopLogLevel`: set it to `info`.** Counting relies on the `desktop_claude_ai_import` event, logged for each claude.ai history import and naming the source organization for sign-in imports. It also requires OpenTelemetry export to your collector and 2.26454.0 or later.